**Annotated reading list for a seminar session on Claude Sonnet 5**

This session studies what Anthropic publishes about one model, Claude Sonnet 5. The model was released June 30, 2026, takes text and images as input, and produces text. It is now a legacy model, and Claude Sonnet 5.6 is the current Sonnet model. Two readings are assigned.

**Reading A: the system card**
https://www.anthropic.com/claude-sonnet-5-system-card

The system card covers two subjects: the safety evaluations of Claude Sonnet 5 and the deployment decisions made for it. Anyone reviewing the safety of this model should treat it as the document to read. Students should come prepared to summarize one evaluation and one deployment decision that they find in it.

**Reading B: the system prompt**
https://platform.claude.com/docs/en/release-notes/system-prompts/claude-sonnet-5

This is the system prompt that Claude Sonnet 5 uses on claude.ai and in the Claude apps. A citation should keep that scope and describe the text as the prompt for those products.

**Citation check**

The two titles begin with the same word, and the host name is the quickest way to tell the readings apart in a bibliography:

- An address on www.anthropic.com ending in `claude-sonnet-5-system-card` is Reading A, with safety evaluations and deployment decisions.
- An address on platform.claude.com, in the docs under `release-notes/system-prompts`, is Reading B, with the prompt for claude.ai and the Claude apps.

An essay that supports a claim about safety evaluations with the platform.claude.com address has cited the wrong reading. The same is true of an essay that quotes the claude.ai system prompt and gives the www.anthropic.com address.